Zero data retention (ZDR) eligibility extends to async tools, the Claude Messages API feature that lets a slow tool call's result come in a later message, though restrictions apply to Covered Models. Used without a message thread, async tools store nothing extra of their own. Message threads are the exception to watch: a thread isn't ZDR eligible, and its own retention governs the entire conversation, including calls that are still running.